Before approving a company-wide rollout of Claude, a chief information officer named Rosa asks her staff what management tools administrators would have.

Anthropic announced four admin controls for Claude business plans on August 20, 2025. Self-serve seat management covers buying seats, allocating them and provisioning users through the admin panel. Granular spend controls set spending limits for the organization and for individual users. Usage analytics show metrics for Claude Code, Anthropic's coding agent, such as lines of code accepted. Managed policy settings deploy and enforce settings across all Claude Code users. Anthropic said it built these controls to give organizations the visibility and management capabilities they need to let employees work productively with Claude. Rosa's staff can report those four items, covering seats, spending, usage and policy.